People click on Marcus's ads for his bookkeeping course and then leave without enrolling. He suspects that the page they land on says something different from the ad, he isn't sure sign-ups are being counted properly, and he wants a way to reach those visitors again.

Each of these concerns appears in the marketplace listing for "Ads Creation & Copy - Automations.app", a plugin in the Claude marketplace. According to the listing, the plugin audits landing-page message match, meaning whether the page's message agrees with the ad's, and it audits conversion tracking. It drafts retargeting copy, the wording for ads aimed at earlier visitors. It also plans creative A/B tests, which compare one version of an ad with another.

Marcus could use the two audits for his questions about the page and the counting, the retargeting copy for visitors who left, and an A/B test plan for comparing ad versions.